**Q: Surely an MCP server registers the same tools no matter which client connects? I want to test that in the Inspector.**

It doesn't have to. A server may legitimately change what it registers based on what the client advertises, and the MCP Inspector web client lets you test this. In Server Settings, **Advertised Extensions** controls which extensions the Inspector declares in `capabilities.extensions`. It is meant as a debugging knob.

You can see the effect with the Inspector's fixture `test-servers/configs/advertised-extensions-http.json`. Uncheck the Tasks extension, reconnect against that fixture, and a tool disappears. The reconnect matters because the setting changes what the Inspector declares at connect.